**Why do my Claude Tag threads in Slack never seem to end?**

*I asked Claude to dig into our signup numbers and got a long write-up. Now the thread just sits there. Did I do something wrong?*

Your task most likely had no finish line. Claude Tag, which you use by tagging Claude in from Slack, gives every task a thread of its own, and that thread closes once someone can confirm the work is done. When a request lacks a verifiable end state, nobody has anything to confirm, so Claude hands back an open-ended report and the thread stays open while you work out what to do with it. Next time, describe an end state that a person can check.